**A failed lookup and a missing user ID look alike to a group rule**

Group information can be missing from an Inference hooks request (Claude Enterprise only) for two reasons. Anthropic may have been unable to look the groups up, or the request may have a null `actor.id`, as many requests from Claude Tag do. Either way the membership is unknown, which does not show that the user is in no groups. The signal is a null or absent `actor.groups`:

```python
groups = frame["actor"].get("groups")
groups_unknown = groups is None  # an empty list is a different case
```